**Q: If I add a VPC endpoint for Bedrock to my Claude apps gateway on AWS, the tasks will still need internet egress for login. Have I got that right?**

You have. In the Claude apps gateway deployment from `examples/gateway/aws/terraform` (anthropics/claude-code), all egress goes through the NAT gateway by default. To keep Bedrock traffic off the public path, create a `bedrock-runtime` interface VPC endpoint and point the upstream's `base_url` in the gateway config at it; the template `gateway.yaml.example` is the reference for that setting. This only moves the Bedrock calls. The identity provider (IdP) still needs internet egress. Because `gateway.yaml` is baked into the image, the `base_url` edit takes effect only after a rebuild under a new tag.